Before changing one tag on a museum's account, the backend of an audio-guide product downloads all the tags, edits one, and uploads the full set. It also omits a tag it wants gone, and the tag keeps reappearing.

The tags live in `metadata` on a Claude Platform user profile, the record for one end customer. An update through `POST /v1/user_profiles/{id}` merges `metadata` key by key. A key in the request overwrites its stored value, a key set to an empty string is deleted, and an omitted key stays untouched, which explains the reappearing tag. With the Python SDK:

```python
import anthropic

client = anthropic.Anthropic()

profile = client.user_profiles.update(
    profile_id,
    metadata={"plan": "annual", "pilot_exhibit": ""},
)
```

This call sets `plan`, removes `pilot_exhibit`, and leaves every other key alone.